**Claude availability in Western and Northern Europe**

Claude can be accessed in nineteen countries of Western and Northern Europe: Austria, Belgium, Denmark, Estonia, Finland, France, Germany, Iceland, Ireland, Latvia, Liechtenstein, Lithuania, Luxembourg, Monaco, the Netherlands, Norway, Sweden, Switzerland and the United Kingdom. Anthropic's list of supported locations in the Claude Help Center includes every one of them.